Streaming messages is the Claude Messages API feature that returns a response incrementally over server-sent events (SSE) instead of in a single piece. It is switched on per request, with one field in the call that creates the Message:

```json
"stream": true
```

The resulting stream carries deltas, meaning incremental updates to the content being generated. Those deltas cover three kinds of output: text, tool use, and thinking.